The Getty Images MCP server includes a feature that its Claude marketplace listing calls "Match visuals to your brand." A user shares their brand guidelines, and the listing says they can then quickly find options that fit their palette, style, and tone. The server is an integration for finding and licensing Getty Images photos, illustrations and footage from a Claude conversation.